**Worked Example: Corporate Groups and Employers Under the claude-code-playground CLA v2.2**

This example uses hypothetical parties to apply the Individual Contributor License Agreement (CLA) v2.2 of the claude-code-playground project, which Anthropic, PBC owns and manages.

*Case 1: a legal entity contributes.* Company S is a copyright owner making the agreement. "You" in the CLA means the copyright owner, or a legal entity authorized by the copyright owner, so S fits the definition. Company P owns exactly half of S's outstanding shares. One of the agreement's tests for "control" is ownership of fifty percent (50%) or more of the outstanding shares, so P controls S. If P also controls Company T, then S and T are under common control. The CLA treats the contributing entity and all entities that control it, are controlled by it, or share common control with it as one party, so P, S, and T form a single Contributor.

A smaller shareholding would not end the analysis. Control also exists through the direct or indirect power to cause an entity's direction or management, by contract or otherwise, or through beneficial ownership of the entity.

*Case 2: an employee contributes.* A developer works for an employer that has rights to intellectual property the developer creates, including the contributions. Section 4, titled Legal Entitlement, has every contributor represent being legally entitled to grant the license. Because the employer holds rights here, the developer also represents one of three things: permission was received to contribute on the employer's behalf, the employer waived its rights for those contributions to Anthropic, PBC, or the employer executed a separate Corporate CLA with Anthropic, PBC.